An existing job that pulls cost and usage reports for a Claude Enterprise organization from `/v1/organizations/analytics/` still relies on supported endpoints, although `user_cost_report`, `user_usage_report`, `cost_report`, and `usage_report` are classed as legacy. The rest of the Claude Enterprise Analytics API carries no such label. A team starting fresh on cost and usage reporting should build on the Usage and Cost Analytics API.